**I was under the impression that beta features are off limits in Claude batches. My responses run long and I want to continue them later. Am I stuck?**

You're not stuck. Most beta features can be used in Message Batches API requests, and Resumable Messages is one of them. Resumable Messages is a beta feature that lets you continue a long response in a later request, and such requests can be included in a batch.

"Most" does leave exceptions. The beta server timeout parameter, `server_timeout_minutes`, is not accepted: a batch request uses the default server timeout, and including the parameter returns a validation error. Leave it out of anything you batch.